**Q: My script runs `claude --bg` and dies with `Workspace not trusted`. What's going on?**

Claude Code checks workspace trust for the directory a background session runs in, both before starting the session and before restarting it. Your script is running `claude --bg` in a directory you haven't trusted.

What happens next depends on where the command runs. From a terminal, the trust dialog appears, and the background session starts once you accept it. From a script, or anywhere else a dialog can't appear, the command exits with the `Workspace not trusted` error instead. Trust the directory by accepting the dialog from a terminal first, then run the script.